**What do I get back from `/claude-api prompt-audit`?**

*Just a list of complaints, or something I can review like a pull request?*

You get findings first, then a patch. This Claude Code command, part of the Claude API skill, proposes its edits as a diff. Here is one hunk from Anthropic's support-desk example:

```text
-After any refund or escalation, verify twice before submitting: re-fetch
-the order, re-check every figure in your reply against the fresh lookup,
-and review the reply a second time for errors.
+Before submitting a refund or an escalation, re-fetch the order and confirm
+every figure in your reply matches the fresh lookup.
```

It also names what it deliberately left alone. In that example, the untouched items were the refund window, the tone requirement, and the quality bar. Your review covers targeted changes, not a rewritten prompt.